A property manager opens an apartment comparison table in Claude on her phone and finds the last column cut off, with empty gutters on both sides. She reports it to Ravi, who had designed the table at one fixed width on his desktop monitor.

The table is an MCP App, an interactive interface inside Claude's conversation, and its mobile layout has to handle variable widths, from a 320pt minimum up to tablet. Ravi has four things to change. He should drop the fixed width and let content reflow gracefully. He should go full-width, removing side margins that waste mobile screen space. He should check the design across the whole range from 320pt to tablet. Finally, he should respect safe areas on notched devices, the regions where content isn't obscured.